**One of my Claude skills fires on requests that have nothing to do with it, and another one sits idle when I actually need it. What's going on?**

Both symptoms point to the description, the field in `SKILL.md` that tells Claude when a skill should activate. Anthropic's guide "How to create Skills" (November 19, 2025) names the two failures. Overly generic descriptions cause inappropriate activation, which fits the skill that turns up on unrelated requests. Descriptions that are missing use cases cause missed activations, which fits the one that stays idle. The guide says a strong description balances specific capabilities, clear triggers, relevant context and boundaries, and it advises refining descriptions if triggering is inconsistent.